It is mid-afternoon at a game studio, and dozens of programmers have long remote sessions open. The IT manager wants to tighten which files they can copy off the build hosts, and she has drafted a message asking everyone to quit and reopen the app.

She can delete the message. Claude Desktop's `remoteFileDownloads` key, which chooses what users can download from an SSH host or a Code session in WSL, picks up a new value from device management, the Enterprise Admin Console, or a bootstrap server without a relaunch. She changes `all` to `limited` in the place that supplies the studio's value, and nobody has to restart.

The key requires Claude Desktop 5.1231.0 or later. Earlier versions don't read the value and offer at most what `limited` allows.